**The risk of running MCP among many authorization servers**

Deployments of the Model Context Protocol (MCP) more and more often involve several authorization servers, identity providers and intermediaries at once. In that setting, an attacker may be able to make a client believe that an authorization response came from a different authorization server than the one that sent it, which can leak tokens or escalate privileges. This threat is called an OAuth mix-up attack, and it is the problem that motivated MCP proposal SEP-2468, dated 2026-03-25.